**I'm hacking on a side idea with Claude and need somewhere to run code. What case does the Sprites listing make for itself?**

The pitch on the Sprites page in the Claude marketplace targets exactly that situation. It claims that, when you are working with Claude on "your next great idea," Sprites are the simplest answer for "where should I run a blob of code". "Simplest" is the listing's own characterization of the product. The listing defines a Sprite as a hardware-isolated execution environment for arbitrary code, which it also calls a persistent Linux computer. The Sprites plugin's MCP server lets Claude create and manage those environments, and its tools include `create_sprite` and `exec`.